To find out whether OneLogin actually created people in Claude, an admin looks at the OneLogin provisioning activity log. That check matters only when SCIM provisioning was enabled, an option limited to Enterprise plans and eligible Console organizations. Every organization, including one on a Team plan, should also ask a test user to sign in through single sign-on and see that they arrive in the organization's workspace. These checks make up the verification step of OneLogin SSO setup.